How long should a client pause before asking the Compliance API for Security posture results again? After a temporary failure, reported as 504 `timeout_error` or as a 503 lacking an `error_code`, use exponential backoff. After exhausting either the endpoint's lower rate limit or the shared Compliance API one (429 `rate_limit_error`, with `error.message` telling which), wait for `retry-after`. Wait for it too when the result could not be produced, and contact Anthropic support a single time if later runs repeat that for one organization. That last case is 503 `overloaded_error` with `error.details.error_code` `posture_evaluation_failed`.